**Q: Got a 400 back trying to delete a skill version on the Claude API. How do I work out which error it was?**

Look at `error.details.error_code` in the response body. The Claude API's Delete Skill Version endpoint, `DELETE /v1/skills/{skill_id}/versions/{version}`, lists two codes in that field, both with HTTP status 400:

- `claude_code_key_creator_not_member`
- `organization_on_hold`

Because the two share a status, the status alone can't tell them apart, and your error handling should branch on the code. These are not the only failures possible. Like any method in the Claude API, this endpoint can also return the general HTTP errors, so keep a fallback path for those.